**One link stays current after an edit**

A team that shared the link to a status page does not need to circulate a fresh one after a correction. When a comment sent to Claude requests a change, the edited page is published at the link people already have, so anyone with it open sees the update. For instance, a comment asking to replace a July churn figure with August's leads to an edit at the existing address. That is how Claude Tag updates pages it published from a Slack channel or channel thread.